Fifty test questions went to a telescope shop's stargazing assistant, and the developer's automated check expects fifty matching entries in the encryption key's log. The check fails on the count.

The expectation is wrong. His workspace on Claude Platform on AWS uses Enterprise Frontier Safeguards (EFS), in beta, with a customer-managed key, meaning his own AWS KMS key registered with Anthropic. After the key takes effect, AWS CloudTrail shows `Encrypt` or `Decrypt` calls on it, but not one for each request. Request totals and key calls therefore can't be matched one to one.

A better check drops the count. It looks for `Encrypt` or `Decrypt` calls once the key has taken effect, and it confirms that each call from outside his team shows `aws-external-anthropic.amazonaws.com` in `userIdentity.invokedBy`. He reports any other caller to his Anthropic account team.